The Enrichley plugin for Claude has parallel tools for two of its features, Company Lookalike (similar companies) and People Search (decision-makers). Each feature has a tool for creating a discovery, a tool for previewing, and a tool for confirming a paid preview. The six tool names are:

```
enrichley_create_company_lookalike_discovery
enrichley_create_people_search_discovery
enrichley_preview_company_lookalike
enrichley_preview_people_search
enrichley_confirm_paid_company_lookalike_preview
enrichley_confirm_paid_people_search_preview
```